**Where do I set `CLAUDE_CODE_DISABLE_DANGEROUS_RM_TIMEOUT` for the Claude Code chat panel in VS Code?**

Use VS Code's own user `settings.json`, not a Claude Code settings file. Add the variable to the `claudeCode.environmentVariables` array:

```json
{
  "claudeCode.environmentVariables": [
    { "name": "CLAUDE_CODE_DISABLE_DANGEROUS_RM_TIMEOUT", "value": "1" }
  ]
}
```

Then start a new conversation in the extension's chat panel. This changes how the panel handles critical-path removals, the `rm` commands aimed at targets Claude Code treats as critical. In `bypassPermissions` mode the panel asks you rather than denying by default, and in `auto` mode the classifier, the model that reviews actions for you, decides.